**Q: What happens in the Linear × Claude Managed Agents bridge quickstart when someone hits Stop in Linear?**

Linear sends Stop as a `prompted` event whose activity carries `signal: "stop"`. A bridge that treated it as an ordinary prompt would start a second session. In the `managed-agents/linear` quickstart, `src/agent.ts` remembers which Claude session is working on each Linear session. On Stop it sends that session a `user.interrupt`, on a best-effort basis, and posts "Stopped." to Linear. When the idle webhook then fires for the interrupted run, the bridge skips its half-finished text.